Message Batches API batches on Claude Platform have two size ceilings. A batch, meaning one group of Messages API requests submitted for asynchronous processing, can contain up to 100,000 requests or up to 256 MB. Both limits apply to a single batch, so a developer counts the requests and also checks their combined size. Work that goes past either number has to be divided across several batches.